The tagging sequence for Claude Enterprise project tags (beta) gets a claude.ai project's usage counted under a value in reports:

1. Look up the tag key, the category to report on, such as `cost_code`.
2. Add the value, such as `CC-4410`, if that tag key needs it.
3. Find the project's ID.
4. Set the tag through the Admin API.

Step 2 is conditional: a tag key takes either any valid value or only the values on a list that it keeps.